Picture an events coordinator with a clear idea for a better way to run her office, stuck because the technical team has to build it and she is waiting her turn. A staff member at Syracuse University described getting past that kind of wait after the university gave Claude to all students, faculty and staff. "I can now make my vision happen," the staff member commented in Anthropic's case study. The remark described a specific change: the person could convey an idea directly, without waiting for an IT team to implement it. The case study does not name the staff member or the idea involved.